While tidying an old shell script, Mei notices two `anthropic-` headers on the call that checks her company's zipped plugin collection. She wonders which she can delete.

The call is Validate Plugin Marketplace Archive in the Plugins API, available to Claude Enterprise organizations. It accepts `anthropic-beta: ce-plugins-2026-09-01` but does not require it. The condition is that a request lacking that beta header must send `anthropic-version`. Mei can drop the beta header as long as the version header stays, and she cannot remove both:

```bash
curl https://api.anthropic.com/v1/organizations/plugin_marketplaces/validate_archive \
    -H 'Content-Type: multipart/form-data' \
    -H 'anthropic-version: 2026-10-21' \
    -H "Authorization: Bearer $ANTHROPIC_API_KEY" \
    -F 'archive=@/path/to/archive'
```

Scripts that still include the beta header keep working, since the endpoint continues to accept it.